`target`, `workspace_id`, `oauth_scope` and `token_lifetime_seconds` join `name`, `issuer_id` and `match` in Anthropic's example federation rule for Google Cloud Workload Identity Federation. Apart from `match`, the example's fields read:

```json
"name": "gcp-inference-worker",
"issuer_id": "fdis_...",
"target": { "type": "service_account", "service_account_id": "svac_..." },
"workspace_id": "wrkspc_...",
"oauth_scope": "workspace:developer",
"token_lifetime_seconds": 600
```

The `target` points at the Anthropic service account that the Google workload is bound to when it calls the Claude API. The values ending in `...` are placeholders for the IDs of your own issuer, service account and workspace.